With a Linux VM and a bash or zsh shell at hand, an engineer can run through a short readiness check. Does the user have Docker access and `sudo`? Are OpenSSL 3 and cosign 3 or later available? Does the firewall pass DNS and outbound TCP 443 to the required hostnames? If each answer is yes and Docker Compose is at 2.24 or later, the machine suits the Docker Compose route for a Claude Enterprise MCP tunnel. A Kubernetes cluster takes the Helm route.